**Where to find worked examples of Claude Code plugin commands**

Authors who want sample slash commands for a Claude Code plugin can study ten of them in one file. The set opens with a simple command, script-based analysis and template-based generation, continues with a multi-script workflow and configuration-driven deployment, covers agent integration and skill integration, and ends with a multi-component workflow, a validated input command and an environment-aware command. All ten appear in `plugin-commands.md`, under the `examples` folder of the command-development skill that ships with plugin-dev in Anthropic's claude-plugins-official repository on GitHub.